To give an agent a task in a Claude Managed Agents session from C#, wrap the text in a `BetaManagedAgentsTextBlock`, place that block in the `Content` of a `BetaManagedAgentsUserMessageEventParams`, and post it as an event. Posting goes through the beta method `client.Beta.Sessions.Events.Send`. A small helper typed on `BetaManagedAgentsEventParams` (import `Anthropic.Models.Beta.Sessions.Events`) serves messages and other events alike:

```csharp
var events = client.Beta.Sessions.Events;
Task Send(BetaManagedAgentsEventParams e) => events.Send(session.ID, new() { Events = [e] });

await Send(new BetaManagedAgentsUserMessageEventParams
{
    Content = [new BetaManagedAgentsTextBlock { Text = "List the files in the project" }],
});
```